**Trim, defer, make access efficient**

Trim it, defer it and make access efficient are the three ways to give a model less input to read on the Claude API. Trimming removes the parts of the prompt that the task doesn't use. Deferring keeps content out of the context until it is needed, as tool search does for tool definitions and skills do for instructions. Efficient access supplies only the data a task needs, for example through a tool that returns one page of a long document.